**I've done on-call for a decade, and the checkout incident in the sre-agent breakout looks easy. What is the Claude Agent SDK workshop really testing there?**

The incident is meant to be solvable. In the sre-agent breakout of anthropics/agent-sdk-workshop, a deploy goes out at 11:42, errors spike at 12:03, and runbook RB-001 covers the situation. The path from deploy to spike to runbook is there to be found.

What's being tested is your prompt: does it get the agent to commit to that path, or does the agent hedge? It's one of the deliberate edge cases in this Python Claude Agent SDK workshop that reward careful prompting, so judge your result by whether the agent takes a firm position.